**A session was created, but the command reported failure**

An `ant` CLI call that creates a Claude API session (a beta resource) ends with exit code 1 and an empty stdout, while stderr shows an error followed by the response body. One cause is a `--transform` GJSON path that matched nothing in that body. The request had already gone out, so the session was created anyway.

```bash
ant beta:sessions create \
  --agent '{type: agent, id: agent_011CYm1BLqPXpQRk5khsSXrs, version: 1}' \
  --environment-id env_01595EKxaaTTGwwY3kyXdtbs \
  --transform idd
```

The path `idd` is a typo for `id`; the body on stderr shows what was created.